Every time store pickup rules change, Keon has to patch the code behind his assistant's stock check. It calls the catalog for the SKU, the inventory service per store and the fulfillment service for cutoffs, then applies substitution rules and pickup eligibility itself. Anthropic's "A guide to the anatomy of effective commerce agents" (September 2, 2026) warns about this pattern, where the tool boundary becomes the place missing backend logic gets stitched together. Such a tool is overloaded with domain knowledge, hard to keep correct as rules change, and carries logic that belongs upstream.

The fix is one backend endpoint that answers the question, called by an agent tool. Not all fan-out is a mistake: a merchant agent's "get today's snapshot" query reads sales, inventory and campaign status in three independent calls.